At a fifty-person architecture firm, one office manager handles both hiring paperwork and the running of the business. This month he must send an offer letter, plan a new hire's first weeks, compare two vendors, and write down a process that only he knows.

Two pre-built Cowork plugins that Anthropic announced on February 24, 2026 divide this work between them. Plugins turn Claude into specialized agents for a role or department. The HR plugin supports people operations across the employee lifecycle, from drafting offer letters and building onboarding plans to writing performance reviews and running compensation analyses. It fits his first two tasks. The Operations plugin manages core business operations, including process documentation, vendor evaluations, change request tracking, and runbook creation, which covers the vendor comparison and the undocumented process.